**Connectors, MCP servers and feedback data**

Connectors, such as Google Drive, are treated separately when a user of an Anthropic commercial product submits thumbs up/down feedback. The feedback data that Anthropic receives does not include raw content from connectors, and this exclusion extends to both remote and local MCP servers. It has a limit, however: data may be included if it was directly copied into the conversation with Claude, since feedback stores the entire related conversation.